Two Claude API responses can look alike, each with a client `tool_use` block and a server call lacking a result, yet describe different states. In one, the server tool has not begun, and `tool_result` blocks start it. In the other, code inside the `code_execution` tool requested the client tool and is paused, so the results resume it. The second case is programmatic tool calling, recognizable because the block's `caller` field names the `code_execution` block.